Point `/review-commerce-agent` at a commerce agent that you already run, and it works in three stages. It maps the agent, compares it with the Claude for commerce reference implementation, and converts the parts you pick. The choice of what gets converted stays with you. This command is one of four in the Claude Code plugin bundled with Claude for commerce, an open-source blueprint for shopping and merchant agents on Claude.